**Q: Which valuation metrics appear on the equity research tear sheet from the S&P Global plugin?**

Five of them, in a table called the Valuation Snapshot, which the S&P Global tear-sheet skill in anthropics/financial-services calls the centerpiece of its Equity Research Tear Sheet. Each metric has a Trailing column and a Forward (NTM) column, where NTM means next twelve months:

| Metric | Trailing | Forward (NTM) |
|---|---|---|
| P/E | | |
| EV/EBITDA | | |
| EV/Revenue | | |
| P/FCF | | |
| Dividend Yield | | |

EV stands for enterprise value and FCF for free cash flow. In the skill's priority order of sections, the Valuation Snapshot comes third, after the Company Header and the Business Description.